To see tinydot sites listed along with their URLs and page counts, a user of Claude's Tinydot marketplace plugin runs `/sites`. Checking site content for issues and possible improvements is a different job, which the same plugin handles with another slash command, `/review`.